A project lead at a translation bureau, Rafael, has one agent that hands work to others. Before a large job, he wants to see exactly which helpers that lead agent has available in this run, in full detail.

He finds them in `BetaManagedAgentsSessionMultiagentCoordinator`, an object in the beta Managed Agents Sessions API on the Claude platform. It is the resolved coordinator topology returned on a session, and it has two fields. The first is `type: "coordinator"`. The second is `agents`, an array holding the full `agent` definitions that the coordinator may spawn as session threads.

Each entry in `agents` is either a `BetaManagedAgentsSessionThreadAgent`, the resolved definition for a single `session_thread`, or a `BetaManagedAgentsAdvisor`, a model that the session's primary thread may consult mid-turn. Rafael's review script loops over the array and handles both kinds.